**Q: How do I get cost per project out of Claude Desktop on 3P telemetry?**

Sum the `claude_code.cost.usage` metric grouped by the `claude.project.id` attribute. That attribute holds the project's ID, and Claude Desktop on third-party (3P) attaches it to its OpenTelemetry export in version 20.12914.0 or later.

Two kinds of activity carry it: a chat or task that belongs to a project, and a Code session running in a project's folder on the user's computer. Each distinct `claude.project.id` then gives you one total in your collector's data. The attribute requires 20.12914.0 or later, so confirm that your devices are on that version before relying on the totals.